Two years into building a fleet-maintenance scheduler on Amazon Bedrock, a developer plans to start sending user profile IDs with the app's Claude requests and asks whether the AWS account needs any preparation on Anthropic's side.

It does. Sending user profile IDs from Amazon Bedrock, or from Claude Models on Google Cloud (Google managed), is one of three cases that call for a linked cloud account: an AWS account, Google Cloud project, or Azure subscription that you have proved you administer. The second case is using Claude through AWS, Google Cloud, or Microsoft Azure and wanting an Anthropic program to apply there. The third is starting to use Claude in another account, project, or subscription that needs the same programs. The developer links the account through Anthropic's Verification Portal. Getting Enterprise Frontier Safeguards or zero data retention on Amazon Bedrock follows a different route.